**Q: Spotted `ANTHROPIC_AWS_WORKSPACE_ID` in an old deploy script. That's a Bedrock setting, isn't it?**

That variable belongs to Claude Platform on AWS. In the Anthropic Java SDK it is read by `AwsBackend.fromEnv()`, while Amazon Bedrock has its own classes, `BedrockBackend` and `BedrockMantleBackend`, in a different artifact.

Besides the workspace ID, `AwsBackend.fromEnv()` obtains its region and credentials from the AWS default region/credential chain. The class ships in `com.anthropic:anthropic-java-aws`, which you install alongside `anthropic-java`, and it is available in beta.

```java
AnthropicClient client = AnthropicOkHttpClient.builder()
    .backend(AwsBackend.fromEnv())
    .build();
```

`AwsBackend.builder()` is the other way to create the backend.